**Q: `anthropic.Transport` and `anthropic.ProxiesTypes` vanished after I upgraded the Python SDK to 1.x. Were they renamed? I also imported a couple of things from `anthropic._types`.**

They were re-exports, and `anthropic` Python SDK 1.x removed them. Four names are gone: `anthropic.Transport`, `anthropic.ProxiesTypes`, and `AsyncTransport` and `ProxiesDict` from `anthropic._types`.

Use types from `httpx2`, the fork of `httpx` that 1.x is built on:

| Need | Use in 1.x |
|---|---|
| Transport type | `httpx2.BaseTransport` |
| Async transport type | `httpx2.AsyncBaseTransport` |
| Proxy | `httpx2.Proxy`, or a proxy URL string |

A proxy URL string needs no extra type:

```python
from anthropic import Anthropic, DefaultHttpxClient

client = Anthropic(
    http_client=DefaultHttpxClient(proxy="http://proxy.example"),
)
```

If your code now imports `httpx2` directly, add it to your declared dependencies.